An admin who accepted a security risk in claude.ai left a construction software company months ago, and the account is deleted. A developer building an incident timeline tool needs to show who made that call and from where.

The Compliance API Activity Feed still has it, within its 6-year retention. In Security posture, the claude.ai page that rates settings against Anthropic's recommended controls, such a sign-off is an attestation. Each attestation activity that a person caused records:

* their user ID,
* their email address at the time,
* the request's IP address,
* the request's user agent.

Any key that covers the organization and holds `read:compliance_activities` or `read:org_audit` can read these values, even after the person leaves the organization or their account is deleted. The timeline tool should present the email as the address held when the action happened.